**`pipeline.compile_policies` and its repair loop**

`pipeline.compile_policies` is the Python function in the Claude Cookbook guide "Content policy enforcement with Claude" that compiles policy prose into a JSON ruleset. It runs a repair loop. After Claude replies, `validate_document` checks the ruleset statically against the extraction schema and the context schema. Any problems found go back to Claude as a fix-only turn. Hallucinated rules are therefore caught by the validator instead of reaching the rule engine, the model-free code that issues verdicts.